**My MCP proposal has no security impact, but it does break one existing behavior. Can I skip the security section and mention the break briefly?**

No on both counts. In a Model Context Protocol (MCP) Specification Enhancement Proposal (SEP), the Security Implications section is stated explicitly, even when there are none, so keep the section and say that there are no implications.

Because your change introduces an incompatibility, the Backward Compatibility section is mandatory. It has to state two things: the severity of the incompatibility and the migration path. Both sections are part of the structure in `seps/TEMPLATE.md` in the modelcontextprotocol/modelcontextprotocol repository.